When a guest asks a hotel concierge bot to book a spa slot that was just taken, the booking function throws an exception. The developer's handler catches it and returns an empty string, which tells Claude nothing about what went wrong.

The Claude API has a direct way to report this. A tool's output goes back to Claude in a `tool_result`; when execution fails, set `"is_error": true` on that result and include an informative error message, such as "The 3 p.m. massage is already booked; 4 p.m. and 5 p.m. are open."

Claude, here Claude Opus 5.6 (`claude-opus-5-6`), then typically acknowledges the error and either tries a different approach or asks for clarification. In this case that could mean asking the guest whether 4 p.m. works. The message should state what failed and why, since Claude picks its next step from it.